**Worked example: a third-party document subpoena through triage**

Suppose an in-house lawyer receives a subpoena seeking company documents in a dispute between two other parties. She runs `/subpoena-triage`, a skill in the litigation-legal plugin of Anthropic's claude-for-legal repository, and gives it the path to the file.

The skill classifies the subpoena as `third-party-docs` and writes a `triage.md` file. That file contains an objections framework, with rows such as relevance, burden and privilege, each marked for verification before it is asserted in writing. She now has the structure of her objections but no letter to serve. The skill does not draft the final objections letter, and that job falls to her and outside counsel. A dedicated objections-draft skill appears in the skill file only as a future item.

The triage also records the motion-to-quash window, and its recommendation addresses whether to move to quash, meaning whether to ask for the subpoena to be set aside. Here too the skill stops short of the act. It surfaces the option and does not make the motion, since the motion is legal work that requires jurisdiction-specific analysis.

At the end, the skill has Claude present the next-steps decision tree defined under `## Outputs` in the plugin's CLAUDE.md. The options are meant to be customized to this particular triage, so in her case they would speak to the objections framework and the possible motion. Presenting the tree completes the skill's part. The skill does not choose a branch for her: the tree is the output, and the lawyer picks.